An accountant moving into stock research has ten years of filings open and wonders which lines and periods belong in a summary of past results. The report template in the initiating-coverage skill, in Anthropic's anthropics/financial-services repository, uses an Income Statement Highlights table with a 3-5 year history. Its sample layout ends in an LTM (last twelve months) column:

```
                    2021    2022    2023    2024    LTM
Revenue ($M)        [X]     [X]     [X]     [X]     [X]
  Growth %          -       X%      X%      X%      X%
Gross Profit ($M)   [X]     [X]     [X]     [X]     [X]
  Margin %          X%      X%      X%      X%      X%
EBITDA ($M)         [X]     [X]     [X]     [X]     [X]
  Margin %          X%      X%      X%      X%      X%
Net Income ($M)     [X]     [X]     [X]     [X]     [X]
  Margin %          X%      X%      X%      X%      X%
FCF ($M)            [X]     [X]     [X]     [X]     [X]
```

Amounts are in $M. Revenue carries a growth rate, while Gross Profit, EBITDA (earnings before interest, taxes, depreciation and amortization) and Net Income each carry a margin. FCF, free cash flow, closes the table.